"Deployment run" is the Claude Managed Agents (beta) term for the record of one trigger attempt. A scheduled deployment starts agent sessions on a cron schedule, and every attempt to do so writes one of these records, successful or not. An attempt can fail when the `environment` resource has been archived or when session creation is rate-limited, among other causes. The record is separate from any session, so trigger successes and failures can be tracked independently of the session lifecycle.